**Q: If Claude asks for three tools in one message, the Go SDK's runner works through them one after another, right?**

No, it runs them in parallel. `BetaToolRunner`, the Anthropic Go SDK helper that handles the conversation loop between Claude and your tools automatically, starts each iteration by sending the current messages to Claude. It then looks at the returned message's `StopReason`, the field that says why Claude stopped. When the value is `tool_use`, the runner executes the requested tools in parallel and adds their results to the conversation, and the next iteration sends the updated messages. You get a runner from the beta Messages client with `client.Beta.Messages.NewToolRunner`.